**At what level does HIPAA readiness apply on Claude Platform on AWS: workspace, organization or the whole company?**

It applies at the organization level. Enabling it covers your whole organization on Claude Platform on AWS, and it doesn't carry over from another Anthropic organization, even one that already has it.

That scope matters when Zero Data Retention (ZDR) is involved. Enabling HIPAA readiness in the Claude Console requires an organization without ZDR. If yours has a ZDR arrangement, set up a separate organization in another AWS account. The separate organization needs an active private offer of its own, and someone with the Admin role enables HIPAA readiness there. Once it is enabled, the configuration is permanent for that organization and can't be disabled by an administrator.